Understanding why one repetition scored as it did takes more than the number, so a hillclimb eval report (claude-api skill, state schema v2) can store supporting detail next to it. The judge's rationale for each metric goes in `explanation`, and the conversation goes in `transcript` as `Turn[]`. A relative path to that repetition's output screenshot belongs in `attachment`. Numeric runtime values such as `latency_s` or `cost_usd` sit in `perf`, and the model id taken from the response sits in `model`. All five are optional fields of `RepResult`.